**Five terms for platforms that offer Enterprise Frontier Safeguards**

Enterprise Frontier Safeguards (EFS) stores a customer's safety data in a bucket held by the platform or by the customer. Offering it to your own customers is in beta on select models and needs Anthropic's approval. A user profile, mentioned below, is the API record that separates one customer's or application's requests from everyone else's.

**Path.** A path is one of three arrangements: the platform holds the key and bucket for a promptable offering, the platform holds them for a non-promptable offering, or the customer holds them. Each begins with the same organization setup of terms, bucket and workspaces, done once.

**Promptable offering.** Ask, "Can end users send open-ended prompts and get open-ended output?" Anthropic provides a test for promptable and non-promptable offerings to settle the answer, and a yes means promptable. When the platform also holds the key and bucket, every customer has to be eligible and is onboarded through approval of their user profile.

**Eligibility mark.** After checking a customer on its own systems, the platform marks that customer's user profile as eligible. The mark doesn't grant EFS, because Anthropic approves or declines it afterward.

**Direct application.** Anthropic tells some platforms that their customers apply straight to Anthropic. Those platforms run no check and set no mark, and each of their customers holds their own bucket and key.

**Offboarding.** A platform can end EFS for a single customer. The actions involved are moving the customer's traffic, removing the mark, or deleting the user profile.